The update session request has a second use on self-hosted Claude Managed Agents: sent with no changes, it resets the session's idle time. An administrator sends it to each session that is idle or `paused`. Timing matters when the agent has been paused. The agent's status must first reach `paused`, not just `pausing`, and the requests should go out just before the unpause request. The reset matters because a session past its idle limit can lose `/workspace` soon after the agent is unpaused.